`/cost-anomalies` is a custom skill that you create in Claude Cowork by saving your cloud cost analysis work. First tell Claude your own rules for the task, such as your tag scheme and the spikes you have already accepted. Then send:

```
Make what we've done in this task so far into a skill called /cost-anomalies.
```

Review the skill, and save it if Claude hasn't already. From then on it runs with your standards.